Facing hundreds of muted error reports, a site reliability engineer named Carmen wants to clear them out in one call instead of one at a time. The `sentry-api` skill reference in Anthropic's claude-tag-plugins repository lists Sentry's bulk endpoint, `PUT/DELETE /api/0/organizations/{org}/issues/`, and describes a hazard in how it picks its targets. Issues are selected by ID or by a search query:

```
DELETE /api/0/organizations/{org}/issues/?id=1&id=2
DELETE /api/0/organizations/{org}/issues/?query=is:ignored
```

With neither selector, the call changes or deletes up to 1,000 unresolved issues. An empty `query=` matches resolved issues too. Carmen therefore checks that her script cannot drop the selector or send a blank query before she runs it with `?query=is:ignored`. For bulk changes instead of deletions, the bulk PUT takes the same body as the single-issue PUT, for example `{"status":"resolved"}`.